Artifact publishing and sharing changes in Claude Enterprise organizations with customer-managed encryption keys (CMEK): an artifact can be shared inside the organization but not publicly. Two other features turn off entirely. Response ratings are unavailable, so members can't give Claude's responses a thumbs up or thumbs down. Claude in Slack declines requests, and an admin turning the product on doesn't change that.